**Lookup sheet: which model IDs support structured outputs, and which rules they follow**

Structured outputs makes Claude's JSON responses, and the inputs of tools marked `strict: true`, follow a JSON schema. These model IDs are listed as supported:

| Family | Model IDs |
| --- | --- |
| Fable | `claude-fable-5-2`, `claude-fable-5-1`, `claude-fable-5` |
| Mythos | `claude-mythos-5-2`, `claude-mythos-5-1`, `claude-mythos-5`, `claude-mythos-preview` |
| Opus | `claude-opus-5-6`, `claude-opus-5-5`, `claude-opus-5`, `claude-opus-4-8`, `claude-opus-4-7`, `claude-opus-4-6`, `claude-opus-4-5-20251101` |
| Sonnet | `claude-sonnet-5-6`, `claude-sonnet-5-5`, `claude-sonnet-5`, `claude-sonnet-4-6` |
| Haiku | `claude-haiku-5-5`, `claude-haiku-4-5-20251001` |

**Reading the version.** Support does not mean identical behavior. Claude Mythos Preview and any model numbered 5.5 or below, for instance Claude Fable 5.2 or Claude Haiku 5.5, belong to the "earlier models" group. By that rule `claude-opus-5-6` and `claude-sonnet-5-6` fall outside it.

**Two differences that depend on the group.**

- Streaming: earlier models deliver structured output in smaller pieces than later ones.
- Keywords from outside JSON Schema: earlier models accept most of them, OpenAPI's `nullable` being one example. Models later than Claude 5.5 return an error instead. A schema that leans on such a keyword can be accepted on `claude-sonnet-5-5` and fail on a later model, so it should not depend on one.

**Data handling.** Eligibility for zero data retention (ZDR) is qualified, and restrictions apply to Covered Models. Neither prompts nor Claude's outputs are stored. The JSON schema alone is cached, for as long as 24 hours from when it was last used. Strict tool use falls under the same terms, since it runs through the same grammar pipeline.